`allowed_callers` is a field placed on the definition of Claude's web search tool. Giving it the value below disables dynamic filtering, the step where Claude runs code over search results before they enter its context window:

```json
"allowed_callers": ["direct"]
```

The field is relevant to `web_search_20260209` and later versions. Those versions use dynamic filtering, and for that reason they are by default not eligible for Legacy ZDR, EFS ZDR or HIPAA readiness. ZDR stands for zero data retention.